**Q: Writing a change ticket to take our self-hosted Claude Managed Agents server off streaming. What goes on line one?**

Line one is the read timeouts. Before you touch the provider or the `streaming` setting, raise the read timeouts of your model gateway and of its proxies to match `limits.model_call_timeout`, which defaults to 20 minutes. A non-streaming server with read timeouts that are too short can fail on long replies.

The remaining lines follow in this order. If the server uses a provider other than `gateway`, remove the settings that `gateway` doesn't accept, such as `inference.model_fallback`, since the server won't start with them, and then switch to the `gateway` provider. Last, set `inference.gateway.streaming` to `false` and apply the change.